**Choosing the level of access**

Kwame, a contractor building a catalogue tool for a furniture retailer, copied an example that makes an automated account an administrator of the client's Anthropic workspace. The client wants a different role and asks what the choices are.

With the public beta Anthropic Terraform provider, the role is set in the `workspace_role` argument of the `anthropic_workspace_service_account` resource, which adds a service account to a workspace. That argument is a required String with four available values:

- "workspace_admin"
- "workspace_developer"
- "workspace_restricted_developer"
- "workspace_user"

Once the client picks one, Kwame writes it exactly as spelled above. For the developer role, his block would read:

```terraform
resource "anthropic_workspace_service_account" "example_workspace_service_account" {
  workspace_id       = anthropic_workspace.example_workspace.id
  service_account_id = "svac_01SDCCSbTxrXDpWc1phhtcfK"
  workspace_role     = "workspace_developer"
}
```

The role applies to the service account in the workspace named by `workspace_id`.